Farid maintains the internal admin handbook at a manufacturing company, and its screenshots show two entries in Claude's Organization settings: Plugins & skills, and Connectors. He needs to know how much to rewrite.

With Claude's unified Plugins change, those two entries become one Plugins group. Inside it are separate pages for plugins, connectors, policy, marketplaces, and requests. Most existing admin controls stay in place, and plugin and connector controls remain mostly separate, so his main job is updating navigation.

One rule does change and belongs in the handbook: from November 30, 2026, Team and Enterprise organizations with Skills disabled also have plugins blocked in the Claude Desktop app. The rollout begins for Team plans on that date and reaches Enterprise plans in the following weeks.